Between 90 and 97% of code implementation is handled by Claude at one software development company, by its co-founder's account, which leaves her time for architecture design and problem solving. The company is Headstart and the co-founder is Nicole Hedley, quoted in Anthropic's customer case study. Headstart defaults to Claude for most coding tasks and committed to it fully once Claude 3.5 Sonnet launched.